**Announcing optional features between MCP client and server**

Kwame's team runs a warehouse assistant on the Model Context Protocol (MCP). To signal add-on features beyond the core protocol, they invented a loose flag with a bare name and check for it on each side.

MCP revision `2026-07-28` has extension negotiation for this. Clients and servers advertise optional extensions in the `extensions` field of capabilities. That field is a map from extension identifiers to per-extension settings objects. A server's capabilities can look like this:

```json
{
  "capabilities": {
    "tools": {},
    "extensions": {
      "io.modelcontextprotocol/tasks": {}
    }
  }
}
```

The key is the identifier and the value holds that extension's settings. Identifiers MUST follow the `_meta` key naming rules, with a mandatory prefix, as in `io.modelcontextprotocol/tasks`. Kwame's unprefixed name does not qualify, so the team gives it a prefix and moves it into `extensions`.